**What did Anthropic announce in June 2026 for people who build Claude connectors?**

On June 8, 2026, Anthropic announced observability for developers building connectors. Connectors are integrations built on the Model Context Protocol (MCP) and listed in Claude's directory. The announcement had two parts. First, developers can monitor how their connectors perform across Claude products, through a dashboard for published connectors that was released in public beta that day. Second, developers can submit connectors to the directory in-app, directly in Claude. One part serves owners whose connector is already listed and who want to see how it is doing, while the other serves developers who want their connector listed.